For Claude Platform, customer-managed encryption keys (CMEK) come with a role, a choice of key service, and a retention condition. CMEK lets Anthropic encrypt certain data at rest with a key the organization creates and controls. Setup takes the Organization Admin role. The key can be held in AWS KMS, Google Cloud KMS, or Azure Key Vault. A workspace that has a key must retain data.